**Scheduled list syncs and reused GitHub names**

A nightly job that pushes the same saved repository list to a Claude Tag Bundle can give Claude access that nobody intended. Names change on GitHub, and a freed name can be claimed by something else. An outdated name is refused in the ordinary case, yet once it has a new holder there are situations where it passes and points at that other repository. Don't rely on the refusal alone as protection. This is how the Claude Tag API (beta, Claude Enterprise organizations only) treats former names in Update Bundle Repositories.